**`managed-mcp.json` and credentials in Claude Code**

`managed-mcp.json` is the file an administrator deploys to give Claude Code a fixed set of MCP servers. Any user on the machine can read it, so API keys and other credentials don't belong in its `env` blocks. Claude Code supports three ways to pass per-user credentials instead:

* `${VAR}` expansion reads a secret from each user's environment.
* OAuth or per-user headers let each user authenticate as themselves.
* `headersHelper` generates credentials at connection time.